An edtech company's help desk keeps receiving tickets that ask for a change to one colleague's record in the Anthropic organization. Beatriz is building an internal Go dashboard where a support agent pastes in an ID, sees the person, and saves an edit.

`client.Organization.Users` in the Anthropic Go SDK gives her both halves. `Get` takes the user ID and calls GET /v1/organizations/users/{user_id}. `Update` takes the same ID plus a body of type `anthropic.OrganizationUserUpdateParams` and calls POST /v1/organizations/users/{user_id}. The two methods share a path and a return type, `*anthropic.OrganizationUser`, so the dashboard can render either result with the same code.

```go
user, err := client.Organization.Users.Get(ctx, userID)
if err != nil {
	return err
}
// body is an anthropic.OrganizationUserUpdateParams
user, err = client.Organization.Users.Update(ctx, userID, body)
```